After a weekend hackathon, a team that built a houseplant-care agent shuts down the server where its tools ran. One teammate assumes the hundreds of test conversations went away with it, and another asks whether the whole thing is a stable release yet.

The project used Claude Managed Agents with a `self_hosted` environment and a prebuilt worker. Managed Agents, those workers included, is in beta on the Claude API and Claude Platform on AWS, under the beta header `managed-agents-2026-04-01`.

Turning off the server did not clear the conversations. Sessions are stateful resources, and their transcripts persist until you delete them, so the team has to delete the test sessions' transcripts itself.

On zero data retention (ZDR), Managed Agents is not eligible, with one exception: self-hosted Managed Agents under Legacy ZDR.